**Worked example: one unused agent blocks an async session in Claude Managed Agents**

A team builds a research agent that lists two predefined agents, a searcher and a summarizer, and also has an advisor. Searches are slow, and by default the agent does nothing else until its tool calls have results. The team wants async tools, so that the agent carries on and answers user messages during a search. A session gets them only at creation, so the Python code asks for them there:

```python
session = client.beta.sessions.create(
    agent=AGENT_ID,
    environment_id=ENVIRONMENT_ID,
    async_tools={"type": "enabled"},
)
```

The call fails with a 400 and `error.details.error_code: "async_tools_unsupported"`. That code has three possible meanings: some model doesn't support async tools, the caller isn't offered them, or the session's configuration isn't offered them.

The team starts with the models, and there are three to inspect:

1. The research agent's own model, taken after any overrides are applied.
2. The searcher's model.
3. The summarizer's model. This session would never have started the summarizer, but the API checks every predefined agent that the agent lists.

The advisor's model can be skipped, since the API doesn't check it. Here the summarizer turns out to use an unsupported model. To get a working session right away, the team creates it again without `async_tools` and lets the user know.

Once a create with the field succeeds, the setting reaches the primary thread, subagents and the threads of workflow runs, and calls waiting in those threads show up on the session stream as they come. The advisor's thread stays outside the setting, as does the thread of an outcome evaluation.